**`shouldQuery` on `SDKUserMessage` (TypeScript Agent SDK)**

`shouldQuery` is an optional boolean on the TypeScript Agent SDK's user input type, `SDKUserMessage`. Setting it to `false` appends the message to the transcript but starts no assistant turn. Claude Code holds the message and merges it into the next user message that does trigger a turn. A typical use is passing along the output of a command you ran out of band, with no model call spent on it.

```typescript
const message: SDKUserMessage = {
  type: "user",
  message: { role: "user", content: "Lint output: 0 errors, 2 warnings" },
  parent_tool_use_id: null,
  shouldQuery: false,
};
```